Odette builds internal tools for an architecture firm. Designers want to talk through drawings in a browser call, silence their microphones when the office gets loud, and put a floor plan on screen for colleagues to see.

The Zoom Video SDK for Web keeps both sound and screen sharing on the media stream returned by `client.getMediaStream()`, according to the singleton hierarchy guide in the Zoom plugin from Anthropic's knowledge-work-plugins repository.

```javascript
client.getMediaStream().startAudio()
client.getMediaStream().muteAudio()
client.getMediaStream().unmuteAudio()
client.getMediaStream().startShareScreen(canvas)
client.getMediaStream().stopShareScreen()
client.getMediaStream().startShareView(canvas, userId)
```

The first three calls start, mute and unmute audio. The presenting designer begins with `startShareScreen(canvas)` and finishes with `stopShareScreen()`. Colleagues watching use a separate call, `startShareView(canvas, userId)`, which views the share of the user whose ID is passed in.